Before approving any new tool, Priya, head of people at a software startup, wants a clear inventory of which records it reaches. Her HR admins have asked to work with the company's Justworks data inside Claude, and she needs to know what that covers.

The Justworks Official MCP Server, a Claude marketplace listing that connects a Justworks account to Claude, names the categories. It gives HR admins access to member rosters, payroll history, paystubs, time-off balances and requests, and deduction information. Each category has matching entries in the server's tool list: list_members for rosters, list_payrolls for payroll history, get_paystub_by_id for paystubs, list_time_off_requests for leave requests and list_deductions for deductions. Priya can compare those categories with the questions her admins handle each week, and they get the access by connecting the company's Justworks account.